**Q: My repo already has a classic branch protection rule on main, so the Sentry autofix server from claude-quickstarts should accept it, right?**

It won't. The server refuses to start unless the default branch has a GitHub branch ruleset with enforcement set to Active, "Require a pull request before merging" and "Block force pushes" enabled, and an empty bypass list. Create it under Settings > Rules > Rulesets > New branch ruleset. A classic rule doesn't pass because it exempts repository admins unless "Do not allow bypassing the above settings" is ticked, and the token usually belongs to an admin. If your GitHub plan doesn't offer rulesets on a private repository, make the demo repository public.